**Decision guide: reading `sources.guest_policy` for a Claude Tag channel**

This guide covers the `anthropic_beta_claude_tag_slack_channel` data source in the Anthropic Terraform provider (`anthropics/anthropic`, public beta). The data source reads a Slack channel set up for Claude Tag, where `guest_policy` is what Claude does while a Slack guest is in the channel. The read-only block `sources.guest_policy` names the settings level that this policy comes from, using the nested attributes `default`, `slack_channel`, `slack_default`, `slack_grid_channel`, `slack_parent_channel` and `slack_workspace`. What can be read next depends on the level.

**If the level is `default` or `slack_default`:** there is no identifier to read. These two levels list no attributes of their own, and the same is true of them under `sources.instructions`.

**If the level is `slack_parent_channel`:** read its one string, `slack_channel_id`. The value starts with `slch_` and identifies the parent channel. The same field appears at this level under `sources.environment_id` and `sources.instructions`.

**If the level is `slack_grid_channel`:** go one step deeper, into the read-only `slack` block, which holds Slack's own identifiers for the channel "under that other workspace." Its `channel_id` begins with `C` or `G`, as in `C0456EFGH`, and its `workspace_id` begins with `T`, as in `T0123ABCD`.

**If the level is `slack_channel` or `slack_workspace`:** these also carry identifiers, in `slack_channel_id` and `slack_workspace_id` respectively.

To see the policy that applies once higher levels are counted, set `include_inherited` to `true`. When it is `false` or left out, `settings` holds what the channel itself stores.